**Keeping certain users out of Claude Code or Cowork after the seat change**

Suppose a Claude Enterprise admin wants only some people to use Claude Code or Cowork. Once the Standard and Premium seats collapse into a single Claude Enterprise seat billed on consumption, a seat tier cannot draw that line anymore. The restriction should be set up ahead of the migration, not after it, and the mechanism for it is role-based access controls (RBAC).